**Polling the plugin for a scan result that never changes**

*A new version of our Claude Enterprise plugin is waiting on its content scan. I keep fetching the plugin through the Plugins API, and `content_scan` still says the same thing. Where's the new result?*

You are reading the wrong object. The plugin's `content_scan` describes only its served version, the one members receive. A waiting version is stored but not served yet, so its scan doesn't appear there. Read the version directly:

```
GET /v1/organizations/plugins/{plugin_id}/versions/{version}
```

The waiting version is normally the newest one, which `latest_version_id` points to. Don't poll for `served_version_id` to catch up with it, because a waiting version might never be served, for example if its scan fails or an upload cancels the wait.